One marker, one entry: a Claude Messages API request of eight blocks with only block 8 marked leaves a single entry in the prompt cache, and positions 1 through 7 receive nothing. If the next request fixes a typo in block 3, or rewrites block 8 itself, the value computed at block 8 no longer matches the stored one. That value is the cumulative prefix hash, which Claude prompt caching calculates over all content up to and including the block that carries `cache_control`.